A freelance media buyer has just started using the Realize Plugin with Claude and wants last month's report for one client. She wonders what has to happen first. The first step is the plugin's `accounts` component. It discovers Realize accounts and captures the `account_id`, the identifier of an account. Every other tool of the Realize MCP, the plugin's connection to `mcp.realize.com`, requires that value. For this reason the plugin's listing in the Claude marketplace says `accounts` "Must run before any campaign or report query." In her case the order is fixed: `accounts` finds the client's Realize account and captures its `account_id`, and only afterward can the report query or any campaign query run.